A request for a custom app can give Claude a concept, a design standard, a feature list and the content to fill the app with. Claude Academy's bucket list use case models this structure. There, the person asks for a boutique-like way to browse life experiences, sets the visual bar at a world-class iOS app, and lists categories, a "My List" for saved items, a toggle between browsing and saved views, and satisfying selection interactions. The prompt closes by asking for beautiful experiences to browse.